**"How you learn": drill-me and explain-to-me**

"How you learn" is Part 2 of `/law-student:cold-start-interview` in Anthropic's claude-for-legal law-student plugin. It takes about 2 minutes and is labeled the key question. The student picks a default learning style. Under "drill-me", the skill has Claude ask, hear the answer, push back and withhold the solution so the student finds it, in Socratic fashion. Under "explain-to-me", Claude is to explain clearly first and then ask questions to check understanding. The default can be overridden in any session.